**Can a Claude Managed Agents session have restricted network access but still allow package managers? Where is that set?**

Yes, and the setting belongs to the environment. A session in Claude Managed Agents (beta) is created from two inputs: a reference to an agent and an `environment_id`. To get a cloud environment with limited networking that permits package managers, set the networking `type` to `limited` and `allow_package_managers` to `True`. In Python, with `agent` being an agent you created earlier:

```python
environment = client.beta.environments.create(
    name="weather-env",
    config={
        "type": "cloud",
        "networking": {"type": "limited", "allow_package_managers": True},
    },
)

session = client.beta.sessions.create(
    agent={"type": "agent", "id": agent.id, "version": agent.version},
    environment_id=environment.id,
)
```

The environment is created once and can be reused across later sessions.